A data scientist has three agent configurations and a spreadsheet with one token total for each. The totals do not show when each setup shrank the conversation or whether the agent had to fetch files again.

The Claude Cookbook context engineering notebook (March 20, 2026) compares strategies with two Python plotting helpers. `plot_trajectories` charts context tokens per turn, cached tokens included, so cache hits do not look like savings. Dashed vertical lines mark turns where tool-result clearing (dropping old tool output) fired, and dash-dot lines mark compaction (summarizing prior turns). Trigger thresholds, the configured token levels for each strategy, appear as dotted horizontal lines. `plot_summary_bars` sets final context size and file-read counts side by side across sessions.

```python
plot_trajectories(results, triggers={"clearing": 20000, "compaction": 50000})
plot_summary_bars(results)
```

Here `results` maps each run's label to its session result, so she supplies one entry per configuration.